An audiovisual technician at a university keeps an inventory of video-conferencing hardware and wants a script that creates, edits, removes and lists those entries in Zoom. She looks for scopes under the `meeting` prefix and finds none for this. The granular OAuth scopes reference in the Zoom plugin, a partner-built Claude plugin in Anthropic's knowledge-work-plugins repository, puts H.323/SIP device endpoints under their own prefix, `h323_device`:

```
h323_device:write:device:admin        create a H.323/SIP device
h323_device:update:device:admin       update a H.323/SIP device
h323_device:delete:device:admin       delete a H.323/SIP device
h323_device:read:list_devices:admin   list all H.323/SIP devices
```

Each endpoint has exactly one scope listed, and it always ends in `:admin`. No unsuffixed form and no `:master` form appear for any of the four.